Noor built a code-review agent that can only read files. She hopes it will remember each project's quirks between sessions, but nothing new ever gets saved, and she has been hunting for a special remembering tool to switch on.

For auto memory in the Claude Agent SDK, no dedicated memory tool is involved. Auto memory lives at `~/.claude/projects/<project>/memory/` and is loaded into the system prompt at session start. The agent writes new memories there with the standard `Write` and `Edit` tools, so those tools must be enabled before it can save anything.

In Python, Noor adds them to her tool list:

```python
options=ClaudeAgentOptions(
    allowed_tools=["Read", "Write", "Edit"],
)
```

The TypeScript option is `allowedTools`. She also checks that auto memory is not disabled through `autoMemoryEnabled: false` in settings or `CLAUDE_CODE_DISABLE_AUTO_MEMORY=1` in `env`.